MCP (Model Context Protocol) servers give an agent ready-made integrations with outside services. In the illustrative email agent that Anthropic uses in its September 2025 Claude Agent SDK article, they let the agent call example tools like `search_slack_messages`, to understand team context, or `get_asana_tasks`, to see whether someone has already been assigned to a customer request. Anthropic adds that the growing MCP ecosystem lets developers add capabilities quickly as pre-built integrations become available, so they can focus on agent behavior.